**Q: When a subagent makes several tool calls in one response, do I send a message per result? And what if it names a tool I never defined?**

The Claude API orchestration-mode example, which runs subtasks as parallel subagent loops, batches them. Its Python code builds one entry per `tool_use` block:

```python
tool_results.append(
    {
        "type": "tool_result",
        "tool_use_id": block.id,
        "content": output,
        "is_error": is_error,
    }
)
```

All entries then go back in a single user message, `messages.append({"role": "user", "content": tool_results})`. The exception is a turn that included `report_findings`, the custom tool that ends the subtask, in which case the function returns the report and sends nothing more.

An unrecognized name still receives a result entry. Its content is `f"unknown tool: {block.name}"` and `is_error` is `True`.